A web designer at a two-person agency likes Anthropic's guidance for building interfaces with an agent, but it discusses styling in a way that doesn't match the Tailwind library his studio uses. Others have solved this by editing, according to Vercel's Chief of Software, Andrew Qu, who built the skills.sh registry for agent skills. Qu told Anthropic that people pull Anthropic's front-end design skill into their own repo and modify it for the libraries they use. The skill talks about composing CSS classes, so people who prefer Tailwind remove that part and replace it with how they compose classes in Tailwind. The result, Qu said, is a personalized skill built on the best practices from the original version. It works because installing from skills.sh gives a local copy.